Portfolio Review is the workflow in the LSEG plugin for Claude that handles a whole bond portfolio. According to the plugin's marketplace listing, it does four things in one step: it prices the entire portfolio, aggregates risk metrics, projects cashflows and runs scenario analysis. It belongs to the plugin's Fixed Income & Rates area, next to Bond Relative Value, Swap Curve Strategy and Bond Futures Basis.